**Does AgentMail let an agent handle whole conversations, and can it find an old email by what it says?**

It does both. In the AgentMail connector for Claude, which gives AI agents their own email inboxes, a thread is a full email conversation, and an agent can list, read, label and delete threads. The thread tools are `list_threads`, `get_thread`, `update_thread` and `delete_thread`. To find mail by its content, the connector offers full-text search across threads and messages. There is one tool for each: `search_threads` for conversation threads and `search_messages` for individual messages. An agent can therefore look for a whole exchange or for a single email within its inboxes.